**We spelled out commit and PR conventions in CLAUDE.md, yet Claude Code doesn't stick to them. Is something else feeding it git rules?**

Possibly. Claude Code adds some guidance of its own, and what you write in CLAUDE.md can compete with it. Commit and pull request rules are a case where this happens. Two settings address it. Use `includeGitInstructions` to turn off the built-in git instructions so they no longer compete with yours. Use `attribution` when what you want to change is the attribution text. Keep in mind that CLAUDE.md is context that Claude tries to follow, with no guarantee of strict compliance even after the conflict is removed.